Terms acceptance for Enterprise Frontier Safeguards (EFS) is an admin's task on both Claude Platform on AWS and Claude Models on Google Cloud (Anthropic managed). The admin opens the Verification Portal from the Claude Console's Grants or Programs page. At that point the procedure splits by platform: each one has its own set of instructions, and the admin follows the set that matches the platform the company is using.